A program outside the `ant` CLI may need the Claude API credential in different shapes. Curl wants just the access token for its `Authorization` header, while a subprocess can take variable lines in .env format. One command covers both cases, and it has a third form that emits the complete credentials JSON:

```sh
ant auth print-credentials --access-token   # bare token
ant auth print-credentials --env            # .env lines
ant auth print-credentials                  # whole JSON
```

That command is `ant auth print-credentials`, and it always hands over the active credential in whichever shape the flag selects.